After a busy quarter, a brand team's coordinator finds the team's animation work hard to navigate. He wonders whether Claude can deal with folders and workspaces as well as the animations themselves.

The Jitter connector, which brings Claude into a user's files on the Jitter motion design platform, lists tools named for exactly these things:

- Files: `create_file` and `list_files`.
- Folders: `create_folder`, `rename_folder`, `delete_folder` and `list_folders`.
- Workspaces: `list_workspaces`.

Going by the names, folders have tools for creating, renaming, deleting and listing, files have tools for creating and listing, and workspaces have one for listing. To use them, the coordinator connects with a Jitter account, signs in with OAuth and approves access to his files, including write access. The listing states that Claude acts only on files in that account.